# The `/review-fi-portfolio` Command in the LSEG Financial Analytics Plugin

Anthropic's GitHub repository anthropics/financial-services includes a partner-built plugin called the LSEG Financial Analytics Plugin. Its commands bundle several calls to LSEG's analytics tools into one analysis. One of them, `/review-fi-portfolio`, works on a fixed income portfolio, meaning a collection of bonds, and turns it into a single consolidated report on risk and return. To get there it prices every holding, adds reference data about each bond, projects the cashflows the bonds will pay, and stress tests the portfolio against changes in interest rates.

Three families of tools supply the data: LSEG bond pricing, YieldBook analytics and yield curve tools. For domain knowledge on portfolio analytics and scenario analysis, the command refers to a separate skill named `fixed-income-portfolio`.

The work proceeds in seven steps, in this order:

1. Gather portfolio holdings.
2. Price all bonds.
3. Enrich with reference data.
4. Project cashflows.
5. Run scenario analysis.
6. Add curve context.
7. Synthesize the report.

The first step collects input from the user, steps two through six each call one tool, and the last step assembles the results.

Five parts make up the finished report: portfolio summary metrics, composition breakdowns, the cashflow waterfall, a scenario P&L (profit and loss) table that names the risk contributors, and curve exposure. The command also fixes the order of presentation. Claude is told to put the portfolio summary metrics at the top and then to treat composition, cashflows and risk analysis in sections of their own.